The internal AI enablement hub for HubSpot's blog team was built in Claude Cowork by Tim B., Principal AI Technical Specialist. Tim B. described the effort as "One person, one session, three hours with rave feedback the same week," and said the quality was far better than it would have been without Cowork. In Anthropic's Q&A with HubSpot leaders, Tim B. added that a multi-week project involving multiple teams is now typically reduced to a few hours.